Through **a policy for new workspaces**, an organization on Enterprise Frontier Safeguards (EFS, beta) can require customer-owned storage. The requirement applies to every new workspace that keeps Sealed Safety Data. Customer-owned storage means that data is held in a bucket in the organization's own cloud account, such as an Amazon S3 bucket.